**Q: So once Claude for Manufacturing builds an HTML report, the chat reply goes away and I have to open the page to learn anything, correct?**

That is mistaken. The plugin's artifact style guide states the rule directly: "The artifact is additive, never a replacement." An artifact here is the HTML page a skill produces, such as a morning production report or a ranked diagnosis. Even when a skill builds one, you still get the short answer in chat. The page sits alongside that reply as the place to go when you want the full picture, so the two do different jobs and the skill is expected to supply both.